Grain's Claude marketplace listing names several search and retrieval tools that Claude can use with the meetings Grain has captured and transcribed. Five have specific names, and two are general tools called simply `search` and `fetch`:

```
search_persons
search_companies
search_meetings
search_recording_segments
citation_search
search
fetch
```

The first four state their target in the name: persons, companies, meetings and recording segments.